A fintech startup's LLM gateway rewrites every upstream failure into the company's own tidy error format. The engineer who owns it is listing which details must survive the rewrite for Claude Code users who work in auto mode.

One item concerns Claude Code's own classifier requests. Claude Code marks some of them with `"fallback_check":1` in the JSON string in `metadata.user_id`, when auto mode's server-side checks don't reach a session. Where the API has stopped accepting these requests from an organization, it returns a `400` whose `error.details.error_code` is `auto_mode_gateway_check_retired`.

Her rewriting code must preserve two things for this error. The status stays `400`. The string `auto_mode_gateway_check_retired` stays in the response, either in `error.details.error_code` or in the error message.